**Interview practice: latency questions for a Claude API engineer**

*"An agent on the Claude API runs overnight with nobody watching. Which limit would you reach for?"*

A strong candidate names a task budget: a single token allowance that every request in the loop spends from, visible to the model as it counts down. It suits unattended loops. The candidate should add that it constrains seconds only indirectly, because its unit is tokens.

*"Now a person is waiting on the result. What changes?"*

The relevant unit becomes seconds. Two prompt changes apply: telling the model that time matters, and showing it the elapsed time against any limit. Most limits bound only the slowest tasks, but these two aim at the typical task as well as the tail. A careful answer notes that the measured effect in Anthropic's documentation belongs to the placement that was measured, so a different placement cannot claim those figures. Pressure to finish can also cost quality, which is why the eval still runs.

*"How would you deliver that clock?"*

Ideally as a mid-conversation system message, meaning a system message added partway through the conversation. That option exists only where the target model accepts such messages. The fallback is to write the clock at the end of the newest user message.

*"The prompt looks fine, yet the slowest requests miss the latency target. Where else do you look?"*

At the client. The timeout and retry settings of the SDK client, whatever its language, should be compared with the target. The application should also keep headroom under its rate limits, since retries that follow 429 errors can otherwise become the slowest part of the distribution.